**Can I skip the agent step in Claude Managed Agents and go straight to a session? I figured a session would make its own agent.**

A session can't start without an agent that already exists, so `agents.create()` is the required first step. Once you have the agent, the session's `agent` field can point to it in two ways: a bare ID, or an object that also names a version. In the TypeScript SDK, where these calls are under `client.beta`:

```typescript
// Bare ID
await client.beta.sessions.create({
  agent: agent.id,
  environment_id: environment.id,
});

// Object with a version
await client.beta.sessions.create({
  agent: { type: "agent", id: agent.id, version: agent.version },
  environment_id: environment.id,
});
```

In both calls, `agent` is the result of `client.beta.agents.create` and `environment` is the result of `client.beta.environments.create`.